A property-management chatbot company wants to move to a fresh storage bucket this week. Two misuse reports in the current bucket are still unanswered, and the engineer hopes to deal with them after the move.

The order runs the other way. With Enterprise Frontier Safeguards (EFS, in beta) on Claude Models on Google Cloud (Google managed), those reports are Safety Cases, raised when automated review finds possible misuse. Replacing an EFS bucket begins with responding to its open Safety Cases and waiting until they close. Cases sit in `gs://YOUR_BUCKET/review-cases/`, and each response file is saved in the same bucket at `gs://YOUR_BUCKET/review-responses/CASE_ID.json`, where `CASE_ID` is the case's `id`. Only after both cases close does work on the new bucket start. After the replacement, the old bucket must be kept working until it expires, because Anthropic still needs it for data already stored.